# Design note: how far a Plugins API read key reaches

Anyone issuing a read key for the Plugins API in a Claude Enterprise organization should know that read access extends to members' own plugins. Besides the marketplaces that the organization owns, each member can have personal marketplaces, which are containers for that member's plugins.

## Which scopes download members' files

Three scopes can download the files of plugins in personal marketplaces: `read:plugins`, `read:org_audit` and `read:compliance_org_data`. The downloadable files include ones that claude.ai's admin settings do not display, so the API can reveal more than an administrator sees in those settings.

Two of these scopes exist for broader purposes:

- `read:org_audit` serves security-audit integrations. It is read-only, and it covers every Plugins API `GET` endpoint with archive downloads, along with User management and Compliance API reads.
- `read:compliance_org_data` belongs to the Compliance API, where it covers organization metadata (names, types, roles, groups) and effective settings. While the Compliance API is on, it also unlocks each Plugins API `GET` endpoint, which lets a Compliance Access Key read plugins alone.

Neither of the two permits a write or marketplace validation.

## Reach across organizations

Some companies link several Claude organizations under one parent. If a key with `read:org_audit` or `read:compliance_org_data` is bound to that parent, it can download members' personal plugin files in any organization beneath it that has Plugins API access. The request selects the organization with the `organization_id` query parameter.

## Recording of downloads

The Compliance API Activity Feed may show these downloads, but no record is guaranteed. A design therefore cannot treat the feed as a complete list of downloaded member files.